Every time a logistics broker signs a new carrier, its onboarding code appends another connection, a few more functions and a label to one ever-growing dispatch agent. The developer wants to know how far this pattern can go.

Each collection on an agent in Claude Managed Agents has a ceiling that applies to the configuration passed to `agents.create()`:

- `tools`: at most 256 entries, covering pre-built, MCP and custom client-side tools.
- `mcp_servers`: at most 20 MCP server connections, each with a unique name.
- `skills`: at most 500.
- `metadata`: at most 16 key-value pairs, with keys up to 64 characters and values up to 512 characters.

One label per carrier exhausts `metadata` at the seventeenth carrier, and one connection per carrier exhausts `mcp_servers` at the twenty-first. Two carriers that would produce the same server name also need distinct names before that point.